**What must be known about each design variant**

For a trade study to compare variants, each one needs a stable identifier that traces to its parameter set, a value for every parameter listed in `parameters_varied`, a status, and a record of where its values came from. A link to a document and any analysis results can be missing, and a hand-typed entry has no document link. The claude-for-manufacturing variant manifest captures this as one row per variant: `variant_id`, `parameter_values`, `status` and `source_ref` are required, while `document_ref` and `analysis_results` are optional.

```yaml
variant_id: V-001
parameter_values: { wall_thickness: 3.0, rib_count: 2 }
```